To see how long each tool call in a Claude Managed Agents session took, how it turned out, and whether the session is idle, running, or held up for your approval, attach a terminal to it. Messages and calls appear as they happen, and a status bar carries the session state. A deleted or `terminated` session can be read but not steered. The ant CLI command behind this display is `ant beta:sessions connect`, from version 1.32.0.